No customer code stored, and none used to train models: that data-protection approach was one of three reasons Anthropic's Bito case study gave for Claude fitting the developer-tools company's requirements. Navigating large codebases and interconnected files through context management was another. Reasoning completed the list, credited with supplying the agentic capabilities of Bito Wingman, the coding agent that Bito offers.